Before approving a colleague's pull request full of elaborate Claude Code hooks (event-driven scripts and prompts), a reviewer named Henrik wants a checklist. The advanced reference in the hook-development skill of the plugin-dev plugin, from anthropics/claude-plugins-official, lists eight best practices for advanced hooks:

1. Keep hooks independent, with no reliance on execution order.
2. Use timeouts, with appropriate limits for each hook type.
3. Handle errors gracefully and provide clear error messages.
4. Document complexity by explaining advanced patterns in the README.
5. Test thoroughly, covering edge cases and failure modes.
6. Monitor performance by tracking hook execution time.
7. Keep hook configs in version control.
8. Provide escape hatches that allow users to bypass hooks when needed.

Henrik can turn each item into a review question, for example whether every hook has a suitable timeout and whether users have a way around a hook when they need one.